**A coworker told me only admins can ever add plugins to a channel for Claude in Slack. Is that true?**

Not always. In Claude Tag, each channel has a Configure page on claude.ai, and its **Tools and access** tab includes a **Plugins** card that lists the channel's plugins. You can add plugins from that card yourself, with one exception: an admin may have restricted editing to admins, and in that case your coworker is right for your channel. This differs from the **Connections** and allowed domains lists on the same tab, which you can view but not change on that page. Send `@Claude !configure` in the channel to get the link, and sign in to your Claude organization to edit.